During a weekend hackathon, Priya and Claude have sketched a small prototype for tracking community garden plots. The code exists, but she has no obvious place to execute it, and she does not want to spend the afternoon comparing hosting options.

The Sprites listing in the Claude marketplace addresses this moment. It claims that, when working with Claude on an idea, Sprites are the simplest answer to the question "where should I run a blob of code". That is the listing's own claim about the product. It describes a Sprite as a hardware-isolated execution environment for arbitrary code, a persistent Linux computer. For Priya, the route is the Sprites plugin, whose MCP server includes `create_sprite` among its tools for sprites and `exec` among its tools for execution.